**Briefing: where the privacy-legal interview answers are used**

The privacy-legal plugin in Anthropic's claude-for-legal repository begins with a cold-start interview. Its answers drive the plugin's other skills, and the interview tells the user which answer goes where.

| Answer | Used by | Effect |
|---|---|---|
| Controller, processor or both | `/dpa-review` | Detects the user's side of the agreement and applies that half of the playbook |
| Regulations that apply | `/reg-gap-analysis` | Diffs each new regulation against the list to see if it reaches the company |
| Regulations that apply | `/use-case-triage` | Spots which regimes apply to a new processing activity |
| Negotiating positions | `/dpa-review` | Redlines every inbound agreement against standards, fallbacks and never-accepts |

A controller uses its own users' data for its own purposes, while a processor handles customers' data for the customers' purposes. The regulations question suggests GDPR, CCPA/CPRA, HIPAA, FERPA and sector-specific rules, and sits beside questions on open inquiries, consent decrees and where data physically lives (US only, EU, multi-region).

Negotiating positions for data processing agreements (DPAs) are gathered in Part 2, which takes 3-4 minutes. The skill warns, "Wrong positions here = wrong redlines every time." It also observes that most privacy teams have DPA positions but rarely write them down.

Escalation is a further input. After asking about team size and whether there is an in-house or outside data protection officer, the interview asks who signs off on harder matters. Its examples include a DPA position above the user's approval threshold, a data subject access request (DSAR) with legal exemptions in play, a novel processing activity that doesn't fit the privacy impact assessment template, and a regulator inquiry. A name, a role or "I decide myself" determines whether the plugin says "you can handle this" or "loop in [X]."